Aisha built a mod, an extension that adds hooks and tools to Claude Code, for her game studio. It registers a tool that looks up art assets. The artists need that tool in nearly every session, so she wants Claude to see its definition from the first message without having to search for it.

Mods register tools with `$.tool.register`. Claude Code 2.1.293 (October 7, 2026) added `isDeferred` to that call. Setting it to `false` lists the tool's schema in the prompt from the start instead of behind tool search, the mechanism through which the model loads tool descriptions. Aisha adds this option to her existing registration:

```js
isDeferred: false
```

The option needs Claude Code 2.1.293 or later, which each artist can check with `claude --version`.